An agent that declares only web tools may still need to track a sandbox, because their dynamic filtering is a form of code execution in the Claude API. Hand-written loops should therefore hold one variable with the most recently received sandbox ID, update it when a response supplies a new value, and leave it untouched when a response supplies none. Once set, it accompanies all following requests. The value is read from `container.id` on the response and sent in the `container` request parameter.